**I've always just modified the `tools` array between requests when the toolset changes. Why is that a problem now, and what replaces it?**

On Claude models with preserved thinking, such as Claude Mythos 5.1, `tools` belongs to each thinking block's prefix, the content that must remain unchanged for returned thinking to pass the prefix check. Adding a tool, dropping one, or merely rewording one mid-conversation changes that prefix. Gaining tools when an MCP server connects has the same effect if your code puts them into `tools`. The replacement on the Claude API is to keep sending the original `tools` value for the whole conversation and to add or remove tools in a system message, a `role: "system"` entry in `messages`.